A freelance media buyer looks after the ad accounts of several clients and cannot check every one of them by hand each morning. What she wants is something that keeps an eye on the accounts at regular times without her having to start each check herself.

The GoMarble plugin for Claude includes this kind of recurring monitoring. Its marketplace listing, which calls it GoMarble's paid media agent inside Claude, says users can "set up agents that watch your accounts on a schedule." The ad platforms it connects are Meta, Google, TikTok, LinkedIn and Microsoft Ads. She would set up such agents through GoMarble so that they watch the connected accounts on a schedule. The same listing states that changes are proposed first and applied only after the user approves them.